Knitting patterns arrive as PDFs with written row instructions, stitch charts drawn as pictures and photos of the finished sweater. A developer building a pattern helper plans to show evidence for every answer, including a reference to the chart where a cable crosses.

Citations in the Claude API can deliver part of that plan. The feature covers text only, not images. For a PDF with `citations.enabled=true`, the API extracts the text and chunks it into sentences, and those sentences are what Claude can cite, with a 1-indexed page number range. The written instructions are therefore citable, but Claude can't cite the charts or photos inside the PDF.

The interface shouldn't promise a reference for picture-only information. Where a chart matters, the developer can supply a written-out version of it as text in a document with citations enabled.